For keyword work inside Claude, four tools share the prefix `get_keywords_`: `get_keywords_by_asin`, `get_keywords_by_keyword`, `get_keywords_new_suggestion` and `get_keywords_rank_history`. A fifth tool, `analyze_keywords`, also concerns keywords. All five appear in the tool list of the Helium 10 plugin on the Claude marketplace, which connects Claude to a user's Helium 10 data and supports only active Diamond plan accounts.